Eight values are available for categorizing a deadline handed off from a law school clinic intake. Seven name a specific kind (response, hearing, statute-of-limitations, discovery, cure-period, filing-window and notice), and the eighth is other. One value is chosen from this list:

```
type=[response|hearing|statute-of-limitations|discovery|cure-period|filing-window|notice|other]
```

That line is the `type` field of the `/legal-clinic:deadlines --add` block, which `/legal-clinic:client-intake` emits in the legal-clinic plugin of Anthropic's claude-for-legal repository.